Yusuf, a backend developer, has one helper that hunts for concurrency bugs and another that merely lists file names. He wants the first to reason harder than the second, and he wonders whether each can have its own rules for tool approval.

Both controls are optional fields of a Claude Agent SDK `AgentDefinition`. `effort` sets the subagent's reasoning effort level to `'low'`, `'medium'`, `'high'`, `'xhigh'`, `'max'` or a number. `permissionMode`, of type `PermissionMode`, sets the permission mode for tool execution inside that agent, though the subagent inheritance rules decide when that mode applies. Yusuf's effort settings in TypeScript:

```typescript
const agents = {
  "race-hunter": {
    description: "Finds concurrency bugs.",
    prompt: "You look for race conditions.",
    effort: "xhigh"
  },
  "file-lister": {
    description: "Lists matching files.",
    prompt: "You list file names.",
    effort: "low"
  }
};
```